**Quick check from someone who's been burned by enums: in a hillclimb `state.json`, is a variant's `target` free text? I wanted to write `"prompt"`.**

It is not free text. In the `hillclimb/v2` schema, which describes the data behind a hillclimb eval report, `target` on a `Variant` takes one of four values: `"system_prompt"`, `"skill"`, `"tools"` or `"code"`. For a round that edited the system prompt, the spelling is `"system_prompt"`:

```json
{ "id": "v2", "target": "system_prompt" }
```

The field is optional. When none of the four values fits a variant, leave `target` out and put your explanation in the variant's `description` string, or in `change_rationale`, which holds markdown.